**Allowed domains from your settings file aren't honored in Claude Code**

If domains you listed under `sandbox.network.allowedDomains` in a Claude Code settings file have no effect, managed settings may have locked the network allowlist. Under that lock, Claude Code honors allowed domains and WebFetch domain rules from managed settings alone. The setting responsible is `allowManagedDomainsOnly`. You can confirm it from `claude doctor` or `/status`, where a warning mentions that setting next to `sandbox.network.allowedDomains` and points to the file whose `allowedDomains` entries are skipped.